**Q: I've used the Claude Admin API against a Console organization for a while. We just added Claude Enterprise. Should I expect it to manage the same objects there?**

Expect a different list. The Admin API serves both kinds of Claude organization, but what it manages depends on which one you are administering:

| Organization | Used for | The Admin API manages |
|---|---|---|
| Claude Console | Building with the Claude API | Members, workspaces, Developer API keys |
| Claude Enterprise | Claude apps such as claude.ai | Members, groups |

Members appear on both lists. Workspaces and Developer API keys are Claude Console concepts, while groups, which connect members to custom roles, come with Claude Enterprise user management. The keys differ too: a Console Admin API key for the first, an Enterprise Admin API key for the second.